A quality technician asks Claude to mark a finished case as done, but the site's list cannot be reached during that run. He needs to know whether his request took effect. Under the `ncr-writeup` skill of the Claude for Manufacturing plugin, it did not. If the Quality Register, the list of nonconformance reports (NCRs), cannot be read or written in a run, the close was not recorded.

The skill has Claude say this plainly and give the cause: "NCR-2026-0141 was not closed in the register: [reason]. The Quality Register was not updated." Its rule is never to report an NCR closed that was not written closed. The technician cannot change the status by hand on the register page either, because the register has no in-page editing.